**Q: Auto memory in Claude Code: can I move where it's stored? Or disable it?**

Both can be done from settings. To relocate it, use `autoMemoryDirectory`, which stores auto memory in a directory you choose. To disable it or bring it back, use `autoMemoryEnabled`, which turns auto memory off or on.

Neither key is restricted to administrators. Both go in any Claude Code settings file, meaning user settings at `~/.claude/settings.json`, project settings at `.claude/settings.json`, local settings at `.claude/settings.local.json`, or the managed settings your organization deploys. If the storage location is your only complaint, `autoMemoryDirectory` is the key to change.